# From SDKAuth to Meeting End: A Timeline of Waits in the Zoom Windows Meeting SDK

The partner-built Zoom plugin in Anthropic's knowledge-work-plugins repository includes a guide to authenticating with the Zoom Windows Meeting SDK using a JWT (JSON Web Token). Read in order, the guide describes points where a call returns but the app still has to wait for a callback before going on.

**Submitting the token.** The app passes its credentials to the auth service:

```cpp
SDKError err = g_authService->SDKAuth(authContext);
std::cout << "SDKAuth returned: " << err << std::endl;
```

A result of `0`, named `SDKERR_SUCCESS`, is good, but the app must now wait for the `onAuthenticationReturn` callback. Any non-zero value is an immediate error, and the guide says to check the JWT format.

**Joining.** Once authenticated, the app creates the meeting service and calls `Join()` or `Start()`. Controllers, the objects that handle audio, video and chat, are not available yet. Until the status reaches `MEETING_STATUS_INMEETING`, a getter such as `GetMeetingAudioController()` returns `nullptr`. The guide names fetching controllers before joining as a common mistake and says to always wait for the `MEETING_STATUS_INMEETING` callback.

**In the meeting.** When `onMeetingStatusChanged` reports `MEETING_STATUS_INMEETING`, the controllers are safe to use. The guide's listener sets them up at that moment:

```cpp
case MEETING_STATUS_INMEETING:
    g_inMeeting = true;
    SetupControllers();  // NOW safe to get controllers
    break;
```

**After the end.** Once `MEETING_STATUS_ENDED` has arrived, controllers are unavailable again, and the pointers to them are invalid.